**Q: What does Claude Approvals actually charge for?**

Claude Approvals bills for two things: classifier runs, and the Code Reviews that a policy asks for. Approvals is the Claude Ship agent, in public beta for Team and Enterprise organizations, that checks GitHub pull requests against the policy you write in `.claude/approvals.yml`. A rule in that policy can name a classifier, such as `claude/code_review`.

Like the other Claude Ship agents, it is billed on token usage through your organization's usage credits, separately from the plan's included usage. Observe mode, where the check reports what your policy would decide, is billed too. A policy can also start billed reviews where the Code Review agent is off, so turning off Code Review alone doesn't end those charges.